When you no longer want the custom script-driven bar at the bottom of Claude Code, there are two ways to turn it off. One is manual: delete the `statusLine` field from settings.json. The other is to tell Claude Code in plain words that the status line should go, using the `/statusline` command with a request such as `/statusline clear`, `/statusline delete` or `/statusline remove it`.